The owner of an internal admin tool wants a person to sign off before the agent runs scripts or uploads files, while ordinary clicks go through untouched. His first attempt returned the reviewer's typed "yes" and every call was refused.

The `confirm` option of the Anthropic TypeScript SDK's beta browser toolset (`browser_toolset_20260801`) is a `(ctx) => boolean` asked before every call. Left unset, nothing is asked. Only `true` approves. Any other answer refuses, an exception refuses too, and throwing `ToolError` lets him word the refusal. Members he doesn't gate need an explicit `true`:

```ts
import type { BetaConfirmContext } from '@anthropic-ai/sdk/helpers/beta/toolsets';

export async function confirm(ctx: BetaConfirmContext): Promise<boolean> {
  if (!['javascript_exec', 'file_upload'].includes(ctx.member)) return true;
  return askUser(promptFor(ctx)); // his own helpers; must resolve to a boolean
}
```

His `promptFor` should show the member, page and input with invisible characters escaped.